**Parallel subagents can miss things or get them wrong. Does Anthropic's orchestration mode example offer any checks?**

*I've built fan-out systems before and worry about unverified output.*

It offers three quality patterns, listed in the description of the Workflow tool, the tool this Claude API example uses to run subtasks as parallel agents. The first is a verification wave, in which a second set of agents checks the first set's findings against the source material. The second is a completeness critic, one agent that hunts for what the others missed. The third is multiphase sequencing: understand, design, implement and review run as separate workflow calls, with results read between phases. These are patterns written into the description for the model to reach for, not API settings.